**If we revoke our customer-managed key mid-export, will the Compliance API mark local session messages as `not_captured`?**

Never. While a customer-managed encryption key cannot be used, for example because you disabled or revoked it or because it cannot be reached, `GET /v1/compliance/apps/sessions/local/{session_id}/messages` responds with 503 Service Unavailable for the affected pages instead of transcript content. Your exporter should not read that as a gap in capture.

Listing local sessions and retrieving a session's metadata are not affected. Under normal conditions, transcripts of local sessions (those run on Claude Enterprise users' machines) are encrypted under your customer-managed key and returned as usual.